# The device profile that connects Claude Desktop to Claude for Government

A fresh install of Claude Desktop connects to claude.ai. For a production rollout on Claude for Government, an IT administrator uses the agency's device management system to push two things to each device: the app installer and a configuration profile that redirects the app.

The profile is short. It holds three keys:

| Key | Value | Role |
| - | - | - |
| `bootstrapUrl` | `https://<claude-for-government-host>/gateway-api/user/bootstrap` | Required. Tells the app where Claude for Government is. |
| `disableDeploymentModeChooser` | `true` | Required. Removes the claude.ai sign-in option. |
| `deploymentMode` | `3p` | Required on Claude Desktop 4.16336.0 or later. Keeps the app on Claude for Government. |

Two of these keys can look redundant, but both are needed. Claude for Government sends `disableDeploymentModeChooser` itself, yet the device profile still has to set it. And although `deploymentMode` is what version 4.16336.0 and later require, earlier versions read `disableDeploymentModeChooser`, so a profile should carry the pair.

Connecting the app takes nothing beyond these three keys, because Claude for Government delivers the remaining configuration to each user after sign-in. Adding more keys usually has no effect. After the app loads a user's configuration from Claude for Government, it disregards the profile's value for most other keys, including keys that have no counterpart on the Config page of the Claude for Government portal. An additional key earns a place in the profile in only two cases: the Claude for Government documentation instructs administrators to add it, or the Claude Desktop configuration reference marks it **MDM only**.